After his agent project was generated, Tomasz, a student new to the field, wanted to know where to read more and which ideas to learn first. He had used the `/new-sdk-app` command from the Agent SDK Development Plugin (agent-sdk-dev) in anthropics/claude-plugins-official, which sets up Claude Agent SDK applications.

The command has Claude provide a getting-started guide once setup is complete and verified. Under useful resources, that guide links to the two SDK references:

- TypeScript: https://docs.claude.com/en/api/agent-sdk/typescript
- Python: https://docs.claude.com/en/api/agent-sdk/python

It also tells Claude to explain four key concepts: system prompts, permissions, tools and MCP servers. For Tomasz, this means the setup is meant to end with reference links for both languages and an explanation of those four concepts, in addition to the project files.